The Anthropic SDKs for Python, TypeScript, C#, Go, Java, PHP, Ruby and Rust share one authentication setup for customer-owned storage on Google Cloud Storage, a feature of Claude Platform's Enterprise Frontier Safeguards beta. Set `ANTHROPIC_AUTH_TOKEN` to an access token that has the `org:admin` scope and belongs to an account with the admin role, then unset `ANTHROPIC_API_KEY`. With both variables present, the SDK sends the API key.

```bash
export ANTHROPIC_AUTH_TOKEN="<access token with org:admin scope>"
unset ANTHROPIC_API_KEY
```